When a new Claude model comes out, the developer of a gardening advice app searches the app's code for a model name to replace. The app runs on Claude Managed Agents (beta), where the model is set on the agent definition, which the server persists and versions. The change belongs there.

Update `model` (C#, Go: `Model`) on the agent. In Python, with an `agent` that was just retrieved:

```python
updated_agent = client.beta.agents.update(
    agent.id,
    version=agent.version,
    model={"id": "claude-opus-5-6", "effort": "medium"},
)
```

The change takes effect on the next session created, except in certain cases that keep the old model. The update replaces the whole `model` value, so include every setting worth keeping. If the agent is managed with `ant apply`, put the object in the agent's file, because updating it another way makes the next `ant apply` refuse to run.